**Per-token prices in an eval cost estimate**

Per-token prices convert an eval's summed `usage` into money, and they must be the prices of the provider that actually serves Claude for the app. First-party Claude API prices should not be assumed for Bedrock, Vertex or another provider; ask the user or look the rates up. Cached reads are priced well below base input tokens, at a rate that differs by model, so they need their own price in the calculation.